Changing a Bundle's instructions, repositories, plugins, credentials or domain entries through the Claude Tag API can return a `400` that concerns the Bundle or the organization's encryption setup. Check `error.details.error_code` for `bundle_on_call`, `bundle_attachment_not_supported`, `cmek_operation_unsupported` or `cmek_not_ruled_out`, where CMEK stands for customer-managed encryption keys. Together these codes are the Bundle errors of this beta API, which Claude Enterprise organizations alone can use.